**Thinking in the Claude API: configuration and response blocks**

Thinking lets Claude reason through a problem before it answers. A developer configures it in a Claude API request through the `thinking` field. The effect of a given `thinking` value depends on the model, so a value that was chosen for one Claude model needs a fresh check when the application moves to another.

Two more things shape a request that uses thinking. Display defaults decide how much of the reasoning the caller sees when the request makes no choice of its own, and certain limits apply once thinking is in use. One of these is `max_tokens`, a hard limit on thinking and text together. The display choice has no effect on cost: the bill is the same for every `display` value, because thinking tokens are billed as output tokens whether or not the response shows them.

On the response side, the reasoning arrives in blocks that a parser has to recognize. A response can contain thinking blocks and redacted thinking blocks. These blocks involve summaries and signatures. They can be streamed, and they can be sent back to the API in a later request.

A summary is not the measure of cost. Writing the summary has no charge, while `usage.output_tokens` includes the full thinking and therefore doesn't match the visible text. The share of that total that went to thinking is reported in `usage.output_tokens_details.thinking_tokens`.

Thinking is a stable feature on the Claude API, Amazon Bedrock, Claude Platform on AWS, Claude Models on Google Cloud and Microsoft Foundry.